Authentication callbacks can be lost in a Zoom Windows Meeting SDK app through nothing more than the order of two lines. If authentication is started first and the event listener is attached afterwards, the listener arrives too late, according to the Zoom plugin's troubleshooting guide. The mistake looks like this:

```cpp
// WRONG: Set listener after
authService->SDKAuth(authContext);
authService->SetEvent(authListener);  // Too late!
```

Swapping the two lines fixes it, so that `SetEvent()` registers the listener and only then does `SDKAuth()` run.